**Unlinking is only a bookkeeping change, isn't it? I figured traffic keeps flowing while we sort out a new approval.**

It affects live traffic. When a Linked billing customer (Claude Platform OAuth, beta) is unlinked, new requests that bill that customer typically stop within about 10 seconds. The timing is the same whether you or the customer did the unlinking.

Those requests remain stopped until you exchange the code of a new approval, so the approval alone doesn't end the gap. Your back end has to complete the exchange.

Work that was already underway is treated differently: a request that is running at the moment of the unlink finishes, and the customer is billed for it.